An internal tool server at a comic-book publisher accepts any caller on the office network, with no sign-in. Its author wants editors to use it from claude.ai to look up artwork deadlines and asks whether it can be connected unchanged.

It can't yet. A Claude Enterprise MCP tunnel, which links claude.ai to an organization's MCP servers through a deployed stack, sets three conditions on each server. The server has to use the Streamable HTTP transport. It has to require OAuth. It also has to fit the limits for MCP servers.

The missing sign-in is the obvious gap. The stack's proxy doesn't authenticate its caller, so any process that can reach the proxy can reach the MCP servers behind it. The author adds OAuth, confirms the transport, and compares the server with the limits before deploying.